A backend contractor added phone features to a Zoom service that already handled chat, and now the two parts interfere with each other. Her colleague's copy, deployed on Lambda, fails in a different way.

The decision tree in the Rivet SDK runbook of the partner-built Zoom plugin (Anthropic's `anthropics/knowledge-work-plugins` repository) has a branch for each problem in `@zoom/rivet` apps.

Collisions between multiple modules, such as Phone and Team Chat, point to duplicate ports or to shared env keys (environment variables) that are incorrectly mapped. She should confirm that no two modules use the same port and that each module reads the values meant for it.

Lambda flow issues point to a receiver type mismatch or a missing `webhooksSecretToken`. Her colleague should check the receiver type and confirm that the token, required for receiver flows, is set.